**Can I dry-run a GitHub-hosted plugin marketplace before connecting it to claude.ai?**

Yes, provided that the repository is public. The Claude API's beta organization endpoints include Validate Plugin Marketplace Repository, which checks whether a plugin marketplace held in a public GitHub repository would synchronize into claude.ai.

```
POST /v1/organizations/plugin_marketplaces/validate_repository
```

The check runs without connecting the marketplace and without storing it, so the request tells you whether synchronization would work and does not add the marketplace. A separate endpoint, `POST /v1/organizations/plugin_marketplaces/validate_archive`, performs the equivalent check for a marketplace directory uploaded as a `.zip`.